Consistent outputs every time is the result that Anthropic claims for giving Claude the details of how a user wants a task carried out. Those details can cover how to create documents, how to analyze data and how to automate workflows. They reach Claude through Agent Skills, which are folders of instructions and resources that package expertise and procedures as reusable capabilities.